**The Billing page in Claude for government**

The Billing page in the Claude for government organization admin portal is meant for organization owners. It shows the balance the organization spends from, any spend caps set on the organization, and the organization's seat allocation. The balance belongs to a billing account, the funding pool that pays for one or more organizations in a tenant. It is displayed only when the organization uses self-managed seat tiers and either manages the account or is the only organization on it.